**Using `ls -ld` to diagnose a Claude Code update hang**

This `ls -ld` command shows what exists at the shell configuration paths that `claude update` and `claude doctor` scan:

```bash
ls -ld ~/.zshrc ~/.bashrc ~/.bash_profile ~/.bash_login ~/.profile ~/.config/fish/config.fish
```

It is useful on Claude Code versions before v2.1.214, where a directory at one of these paths made both commands hang. Read the first character of each output line: `d` marks that path as a directory. A line reading `No such file or directory` means the path is empty, so it isn't causing the hang.